**Mocking a cited reply for unit tests: what goes in the fake citation?**

*I want fixtures for our RAG service that don't hit Claude's Messages API. We send our documents as `search_result` blocks.*

Give the fake citation seven keys: `type`, `source`, `title`, `cited_text`, `search_result_index`, `start_block_index` and `end_block_index`. The `type` value is fixed at `"search_result_location"`. Both `source` and `cited_text` are strings, `title` is a string or null, and the three index fields are integers. Citation objects sit in the `citations` array of a response text block.

```json
{
  "type": "search_result_location",
  "cited_text": "Refunds are issued within 14 days.",
  "source": "kb://article-1234",
  "title": "Refund Policy",
  "search_result_index": 0,
  "start_block_index": 0,
  "end_block_index": 1
}
```

Keep `end_block_index` above `start_block_index` in every fixture, as it is in real responses.